**Q: I made a wireframe with Design in Claude Desktop on our third-party setup. Can I get it into Canva or Miro without downloading files?**

Yes, provided you run Claude Desktop on third-party (3P) 20.10192.0 or later. Open the design and click **Export**. Under **Send to**, you'll find the supported apps that you can send it to, such as Canva, Gamma, or Miro.

That list is filtered for you personally. An app appears only when two things are true: its connector is set up for you, and you haven't turned that connector off. If Miro is missing from **Send to**, check whether the Miro connector is set up for you and whether you switched it off. The option is for designs only; slide decks can't be sent this way.